An operations director at a logistics firm wants to try an AI teammate and is debating whether to open it to the whole department at once. Claude Academy's advice for launching a human-agent team, meaning people and an AI agent working together, is much narrower: choose one collaboration space, three to five people, and a single agent. The group should be small and should have a project that its members need to complete together. Trust matters in the choice as well, since teams with high trust work best for initial experimentation. In practice, the director might pick the four people planning the warehouse move, who have worked closely for years, and add one agent to the space where they already coordinate that project.